**My scripts compute paths on the fly, and Claude Code keeps flagging things like `rm -rf "$(pwd)"`. Can I switch that off?**

You can. Claude Code flags a recursive `rm` whose entire target is the output of a command substitution, because it has no way to check that target before the command runs. It handles the command as a critical-path removal, meaning a deletion aimed at a protected directory such as your working directory or home directory.

To disable this check, set the following in the environment that launches Claude Code:

```bash
CLAUDE_CODE_DISABLE_SUBSTITUTION_RM_PROMPT=1
```

The variable turns off the check on targets that consist only of command substitution output. It is specific to that one case.